A technical writer keeps a Claude Code session called release notes, with a space in the middle. From the session where a bug fix just landed, she wants to point Claude at that one by name so it hears about the fix, and she isn't sure how to type a two-word name.

In Claude Code's cross-session messaging, an `@` mention names the session that should receive a message (v2.1.232 or later). A name holding a space, or any character outside letters, digits, hyphens and underscores, goes in double quotes:

```text
Let @"release notes" know the login bug is fixed
```

A name like `api-worker` needs no quotes, since it uses only letters and a hyphen. If she picks the session from the typeahead, Claude Code adds the quotes for her.